Seeing what is at risk, in review or still in progress across an accounting practice is a matter of following its flows by assignee, due date or status. Claude can do that tracking with practice data read from Dext, the bookkeeping automation platform. On the Claude marketplace, this capability is listed under the Workflow features of the Dext connector.